**Excluding certain Slack channels from Claude on the Team plan**

Suppose Claude should answer in most Slack channels but stay out of a few. A Team organization with the single **Respond in channels** switch can't do this with the switch, which covers all connected workspaces' channels together and offers nothing channel by channel. The Claude Tag feature for this purpose is blocked channel patterns, which the admin adds for the channels to exclude.